**Two replay targets compared: `/v1/messages/count_tokens` and `/v1/messages`**

Claude API models with preserved thinking (Claude Fable 5.2 and 5.1, Claude Mythos 5.2 and 5.1, Opus 5.5+, Sonnet 5.5+, Claude Haiku 5.5) bind each `thinking` block to the system prompt, tool set and messages that came before it. A block replayed after any of these changed is rejected or removed, depending on whether `thinking.block_binding.prefix_mismatch_behavior` is "error" or "drop_block". Both endpoints below run this conversation check, so either can test captured traffic.

| | `/v1/messages/count_tokens` | `/v1/messages` |
|---|---|---|
| Cost | Free, and nothing is sampled | Every request is billed |
| "error" mode | The same 400, with the `anthropic-thinking-prefix-mismatch` header if present | 400 before any output |
| "drop_block" mode | 200, and the failed block is missing from the count | The block is removed and reported |
| `input_transformations` (the response's list of affected blocks) | Never returned | Lists each dropped block |

The diagnosis header in that table is unpublished and may change or stop, so nothing should depend on it.

The counting endpoint belongs first in the sequence, and in "error" mode, where each 400 marks a break and its location:

```text
python3 shared/preserved-thinking-migration/drop_block_probe.py captures/ --yes --count-tokens --mode error
```

That pass cannot say how many blocks were lost. Only the paid replay can, and its price is roughly the request count times the input size of those requests at current rates, which should be looked up and not recalled. Output adds little: the verdict is reached before the first output token, which is why the `drop_block_probe.py` replay script limits `max_tokens` to 16 by default. `--max-requests` and `--max-conversations` keep an initial paid run small.

The shared check also has a production consequence. An application that counts tokens ahead of each request in "error" mode meets the 400 at the counting call, before `/v1/messages` is reached.